# How to page through WIF resources with the Admin API

Workload Identity Federation (WIF) on Claude Platform has paginated list endpoints for service accounts, federation issuers and federation rules (the bindings between an issuer and a service account). All three take the same paging parameters.

## Over raw HTTP

1. Choose a page size with `limit`. It accepts 1 to 100 and defaults to 20.
2. Send the request and read the response. A list of rules looks like this:

```json
{
  "data": [{ "id": "fdrl_...", "name": "gha-deploy", "...": "..." }],
  "next_page": "..."
}
```

3. Copy the `next_page` value into the `page` query parameter of the following request. The response field and the request parameter have different names.
4. Add `include_archived=true` if archived resources should appear. Archiving is only a soft delete, but lists leave those resources out unless asked.

## With an Anthropic SDK or the CLI

The SDKs handle the cursor and fetch later pages on demand as you iterate. The `ant` CLI does the same.

| Language | Iterate with |
| --- | --- |
| Python | `for` |
| TypeScript | `for await` |
| C# | `Paginate()` |
| Go | `ListAutoPaging()` |
| Java | `autoPager()` |
| PHP | `pagingEachItem()` |
| Ruby | `auto_paging_each` |
| Rust | `auto_pager()` |

## The list that needs no paging

`GET /v1/organizations/federation_rules/{rule_id}/workspaces` shows the workspaces where a rule can mint tokens, and it returns the complete set at once. The same path accepts `POST` for adding a workspace after the rule has been created. To remove one, send `DELETE` to `/v1/organizations/federation_rules/{rule_id}/workspaces/{workspace_id}`.